# Comparison: what the API cleans and what it leaves to you

Several strings that originate in a webpage end up as text Claude reads when an application uses the Claude API's browser use tool (`browser_toolset_20260801`). Tab data travels in the `browser_state` content block that the application attaches to a `tool_result`. The handling differs by string.

| String | What the API does | What the application does |
| --- | --- | --- |
| Tab `url` | Renders it verbatim | Sanitizes page-supplied URLs before filling `tabs` |
| Tab `title` | Escapes double quotes and backslashes | Does not pre-escape; truncates or drops suspicious titles |
| Download `url`, `path`, `error` | Quotes and escapes them as it does titles | Treats them as untrusted |

Tab URLs get no rewriting at all, so they are a direct prompt-injection surface: text planted by a page to steer Claude. Titles carry the opposite trap for careful developers, since a title escaped by the application is escaped again and reaches Claude double-escaped. Escaping also leaves the words intact, so titles remain a prompt-injection surface as well.

Size and character checks apply to every `tab_id`, `title` and `url`: 4,096 characters at most, and no control characters (including newlines) or Unicode line or paragraph separators. One block holds no more than 100 tabs and 200 state changes. A short, single-line hostile title passes all of this, which is why these limits count as a minimum and not a defense.

Logs form a fourth category. The optional members `read_console` and `read_network`, off by default, let Claude diagnose problems such as a failed request behind a spinner without repeated screenshots. Their entries are page-controlled and often hold secrets like tokens in request URLs. Redact credential-like values that should stay out of Claude's context, and truncate very long entries.